"How much is outstanding", "what did we pay last month" and "what do we owe" are questions that a company paying contractors through Wingspan can put to Claude. Answering them means looking up the amounts owed to contractors, and a related lookup traces what became of one specific payment. In the Wingspan plugin for Claude, both lookups belong to the component named checking-payments.